**Q: Since the Claude Security plugin is built to look for dangerous code, I figured it defends itself if I point it at a malicious repo. Is that true?**

It does not. The trust model in the security policy of the Claude Security plugin for Claude Code states: "The code you scan is trusted." The plugin makes no attempt to stop a hostile repository from influencing a scan. For the same reason, anything downstream of a hostile repository is out of scope for security reports about the plugin. If the code is something you do not fully trust, the policy tells you to sandbox the whole Claude Code session before working with it.